For a service account on Claude Platform on AWS that runs synchronous inference in one production workspace and signs with SigV4, a single `Allow` on that workspace's ARN suffices. It lists `CreateInference`, `CountTokens`, `GetModel`, `ListModels` and `GetWorkspace`, each prefixed with `aws-external-anthropic:`. Two needs fall outside that ARN and take their own statements. Authenticating with an API key takes this one:

```json
{
  "Effect": "Allow",
  "Action": "aws-external-anthropic:CallWithBearerToken",
  "Resource": "*"
}
```

Enumerating workspaces takes another `Allow` on `Resource: "*"`, this time for the account-scoped action `ListWorkspaces`.